A bookkeeper at a small catering business keeps the monthly budget in a spreadsheet. She would like help looking over the figures and fixing mistakes, but she is uneasy about edits landing in her working copy before she has seen them.

One option in the Claude marketplace fits her concern: the Deepcalc plugin. It is listed as Anthropic verified and is made by system operator. Its purpose is to read, check and change spreadsheets in Deepcalc, so it applies when her spreadsheets are kept there.

What matters most to her is how edits are handled. With the Deepcalc plugin, every change waits on a branch for the person. A correction to one of her totals would therefore sit on a branch, waiting for her, and the same holds for any other change made through the plugin.